A deal team's presentation specialist is planning his week. An associate has told him that Claude will draft the buyers' document for a company sale, and he needs to know what files will land on his desk and whether the charts arrive separately.

The associate is using the cim-builder skill from the Investment Banking plugin in Anthropic's anthropics/financial-services repository. The fourth and last step of its workflow defines the output for a Confidential Information Memorandum (CIM). The main deliverable is a Word document (.docx) with professional formatting, and the charts and exhibits are embedded in that document. Detailed financials come in a separate Excel appendix.

He should therefore expect two files: the formatted Word document containing its visuals, and the Excel workbook alongside it.